An electric utility's platform team asks for a work estimate: what must change in their identity setup before the new outage-report summarizer can call the Claude API? They already operate SPIRE along with its OIDC Discovery Provider, the helper that publishes the trust domain's signing keys.

With that in place, Workload Identity Federation (WIF) needs only three items on the SPIRE side:

1. SPIRE Server's `jwt_issuer` has to match the discovery URL, because it becomes the `iss` claim in each token.
2. The summarizer needs a registration entry as the workload that calls the Claude API.
3. The summarizer needs a way to fetch a JWT-SVID, its SPIFFE identity as a signed JSON Web Token, with the Anthropic audience `https://api.anthropic.com`.

The federation issuer and federation rule are separate work, done on Anthropic's side.